Reading through a colleague's weather tool on a Model Context Protocol (MCP) server, Ines, a developer at a sailing school, sees that the hourly forecasts come back tucked inside a one-key object. She asks why the list is not returned directly.

The wrapper is a workaround for an earlier rule. Before MCP proposal SEP-2106 (created 2026-01-06), `structuredContent`, the field holding a tool's returned JSON, was defined as `{ [key: string]: unknown }`, an object with string keys. A top-level array was impossible, so developers wrapped arrays in a container object:

```json
{
  "forecasts": [
    { "hour": "09:00", "temp": 68, "conditions": "sunny" }
  ]
}
```

SEP-2106, which has Final status, lets `structuredContent` be any JSON value that conforms to the tool's `outputSchema`, the schema describing its results. Under that design Ines can drop the `forecasts` key, once she has confirmed the rule in the current MCP specification and changelog.